Disable API Key (`POST /v1/organizations/api_keys/{api_key_id}/disable`), a beta organization endpoint of the Claude API, can return two specific error codes: `api_key_requester_unconfirmed` and `sandbox_egress_restricted`. Each comes with HTTP status 403, and each appears as the value of `error.details.error_code` in the response body. Like any method of the Claude API, the endpoint can also return the general HTTP errors.